Managing legal requests from within Claude is reflected in the names of four tools: `legal_request_action`, `legal_request_comment`, `list_legal_requests`, and `show_legal_request`. All four carry the words "legal request" in their identifiers, in singular or plural form. They belong to the LinkSquares plugin on the Claude marketplace, where they account for four of the plugin's 14 listed tools.